Server-side compaction is the Claude Platform feature that summarizes a long conversation on the server, and it already tells the model what the summary must retain. That direction matters because Claude Fable 5.1 responds well to being told explicitly what to keep. The summarization instruction recommended for Claude Fable 5.1, a prompt that lists six kinds of information to preserve, is aimed at the other case: developers whose own client code compacts the conversation and so has to supply that direction itself.